**I assumed Research in Claude had its own quota, but I hit my usage limit sooner than usual after a few research sessions. What happened?**

Research doesn't have a separate quota. It is subject to the same limits as standard Claude conversations. What you noticed is expected, though: research sessions can use up those limits faster, because Claude retrieves multiple sources and provides comprehensive responses. If you want to conserve usage, click the blue indicator at the bottom of the chat window to disable Research for questions that don't need it. Research is offered on paid plans (Pro, Max, Team, or Enterprise) in Claude on the web, Claude Desktop, and Claude Mobile.